`report_chat:read:admin` belongs to the Report category of Zoom's classic OAuth scopes and carries the description "View your team chat history report". Only two APIs are associated with it: Get chat message reports and Get chat sessions reports. These details appear in the classic scopes reference of the Zoom plugin's oauth skill, which is published in the anthropics/knowledge-work-plugins repository on GitHub.